**An ungrouped event with at most one output token**

While tracing why a developer's cost is absent from their group's total in the Claude apps gateway (a feature of v2.1.327 or later), you may find a `spend.metered` audit event that has no `billing_group` and an `output_tokens` value of one or less. Skip it during troubleshooting if it came from the check described here, because that event is expected to carry no group. Its origin is the usage-limits check that Claude Code performs at moments such as startup.